An intern at a property management firm, Kofi, has been asked to add a panel to the email-agent demo (anthropics/claude-agent-sdk-demos) that lists maintenance requests and remembers them. He has written a React view but can't tell what else has to exist before it shows real data.

The demo's UI State and Components System lays out four steps for a custom stateful component:

1. Create a UI state template in `agent/custom_scripts/ui-states/`, which defines the data structure and its `initialState`.
2. Create a React component in `client/components/custom/`, which receives `state` and `onAction`.
3. Register the component in `client/components/custom/ComponentRegistry.ts` under a string key.
4. Create an action in `agent/custom_scripts/actions/` that updates the state and returns the component to render.

Kofi has made a start on the second step. The template, the registration and the action remain. The demo includes a complete Task Board implementation that he can compare his work against.